**Q: If a compaction block appears in Claude's response, that means compaction worked, right? I'm using the C# SDK.**

The block's presence isn't enough. In the Anthropic C# SDK, `BetaCompactionBlock.Content` is null when compaction failed, so test that property after narrowing the block:

```csharp
foreach (BetaContentBlock block in resp.Content)
{
    if (block.TryPickCompaction(out BetaCompactionBlock? compaction))
    {
        Console.WriteLine($"compacted: {compaction.Content is not null}");
    }
}
```

Here `resp` is the `BetaMessage` returned by `client.Beta.Messages.Create` with the compaction beta, `compact-2026-01-12`, enabled. The expression `compaction.Content is not null` is true on success and false on failure. Print only that boolean, since the content itself can hold secrets and should not be shown or logged.